**Q: A colleague at another company saw a spend limit picker on the Launch Claude Tag step. I see "Buy usage credits" there. Why is mine different, and can I skip it?**

The **Buy usage credits** step replaces the spend limit picker when your organization pays by card in US dollars and has no credits loaded. You can load credits there, or select **Skip** to continue Claude Tag setup without them. If you skip, nothing runs in your Slack channels until the balance is funded. Your colleague's organization may already have credits, or it may bill differently: invoiced organizations and those billing in other currencies see the spend limit picker regardless of balance.